# Questions from a Vim user writing a prompt in Claude Code

**I turned on Claude Code's Vim mode for the prompt input. Do all my Vim commands work?**

Not all of them. The mode covers a subset of the motions and operators from NORMAL mode and VISUAL mode. You can move with `hjkl`, select with `v` or `V`, and apply `d`, `c` or `y` to text objects, among others.

**I pressed Enter while inserting text, and my unfinished prompt was sent. Why?**

Enter submits the prompt in Claude Code even in INSERT mode, which departs from standard Vim. Ctrl+J inserts a newline, and so do `o` and `O` in NORMAL mode.

**I ran `df]` and my whole paste vanished. What happened?**

Claude Code shows a large paste as a placeholder such as `[Pasted text #1 +120 lines]`. When a vim delete through an `f` or `t` motion covers a range that reaches inside the placeholder, Claude Code removes the placeholder whole rather than leaving a fragment of it.

**Can I get it back?**

Yes. After a vim delete, press `p` in NORMAL mode to paste the deletion back.

**Does the same thing happen with non-Vim shortcuts?**

It does. A word or line shortcut such as `Ctrl+W` or `Ctrl+K` also takes out the entire placeholder when its range reaches inside. The restore key is different in that case: use `Ctrl+Y` after those shortcuts.